A machine learning engineer finds that candidate models look alike on single-step tests, while her product needs many steps done in sequence. Dev Seth, Manager, Product Engineering at Vapi, described this difference for Composer, Vapi's agent for building voice agents. Vapi had tested Claude Opus, Sonnet and Haiku alongside models from other providers. "The accuracy gap between Claude and the other models we tested widens with chain length and tool specialization," Seth said. Chain length refers to how many tool calls follow one another. He explained why it mattered: "Composer often picks the right tool, chains a dozen of them in the right order, and tunes an assistant's settings across many interdependent configs. Claude gets the full chain right far more often." The comparison is Seth's and concerns the models Vapi tested.